# Annotated listing: a traced issue-triage tool built on the Anthropic C# SDK

The listing below belongs to a small tool that discusses issues with Claude and prints its OpenTelemetry spans (timed operations in a trace) to the console. The `parameters` and `session` variables are prepared elsewhere in the program.

**Part 1: console output.** A tracer provider collects spans, and `AddConsoleExporter()` prints each one. The SDK's spans need only the `com.anthropic.sdk.csharp*` subscription and an `AnthropicClient`. The `"MyService"` line is there for Part 4.

```csharp
using Anthropic;
using Anthropic.Core;
using System.Diagnostics;
using OpenTelemetry;
using OpenTelemetry.Trace;

using var tracerProvider = Sdk.CreateTracerProviderBuilder()
    .AddSource("com.anthropic.sdk.csharp*")
    .AddSource("MyService")
    .AddConsoleExporter()
    .Build();
```

**Part 2: content.** A plain `AnthropicClient client = new();` would be enough to get spans printed. This tool also wants content recorded, so it picks `OpenTelemetryContentMode.Content` while constructing the client. That type is the reason for importing `Anthropic.Core`.

```csharp
AnthropicClient client = new()
{
    OpenTelemetry = new() { Traces = new() { ContentMode = OpenTelemetryContentMode.Content } },
};
```

**Part 3: one conversation.** `WithOptions` returns a client that carries the conversation ID in `OpenTelemetryRequest`. Calls belonging to that conversation are made on `conversation`.

```csharp
var conversation = client.WithOptions(options => options with
{
    OpenTelemetryRequest = new() { ConversationId = "conv_42" },
});
var message = await conversation.Messages.Create(parameters);
```

**Part 4: a parent span.** Elsewhere the tool sends an event to a session through the client's `Beta` namespace. `ActivitySource`, from `System.Diagnostics`, creates the tool's own span, and the `using` block keeps it open while the SDK call runs. In this fragment, `parameters` contains a `user.message` event.

```csharp
var source = new ActivitySource("MyService");

using (source.StartActivity("summarize_issues"))
{
    await client.Beta.Sessions.Events.Send(session.ID, parameters);
}
```